**My client caches MCP prompt lists per server URL. If the result says `"cacheScope": "private"`, is that fine even when the access token changes?**

Keying on the server URL alone isn't sufficient. For a `prompts/list` result in Model Context Protocol (MCP) version 2026-07-28, `"private"` allows caching, but the response MAY be reused only inside the same authorization context. Caches MUST NOT be shared from one authorization context to another. A different access token, for example, calls for a different cache, so a list stored under one token cannot answer a request made with another. Serving one copy across contexts is permitted only for results marked `"public"`.